**Cloud sessions aren't running on my laptop, so I can use bypass permissions there, right?**

No, Bypass permissions isn't available in Claude Code cloud sessions. The permission modes they offer are Accept edits, Plan, and Auto.

For fewer interruptions, consider Auto, where a classifier model reviews actions instead of prompting you. It appears unless your organization turns it off, and on claude.ai/code it's grayed out when the selected model doesn't support it, so check the model if you can't pick it. Accept edits also cuts prompts: in most cloud sessions it lets Claude run most shell commands and make most file edits without asking. To switch on claude.ai/code, click **+** in the prompt box and select **Permission mode**, or use the mode dropdown if that option is absent.